**I've written a few integrations before and would expect a bulk call. How does the TRES contacts import handle volume?**

There is no bulk endpoint for contacts in the TRES API, according to the tres-import-contacts skill in the TRES Finance plugin for Claude Code, so it sends individual mutations and controls how many run at once. With fewer than 20 contacts, it fires every name mutation in parallel and then every tag mutation in parallel, which the skill describes as fast and safe. Bigger imports are processed in batches of 10 parallel calls so the API isn't overwhelmed. During those larger runs you get a progress message every 25 contacts, such as "Imported 25/142...".